**Q: What counts as an ack in oncall-kit, and how long before it escalates?**

Anthropic's `oncall-setup` skill defines an acknowledgment as an explicit affirmative from a human: "ack", "on it", or the team's designated reaction from a person. Bot posts, alert traffic and passive emoji do not count.

The timeout starts to matter when Claude posts a page-severity finding and @-mentions the routed owner. During the Interview phase, the skill suggests waiting 15 minutes and then escalating to the escalation handle the team named, but the human sets both the clock and the ladder. If the team gives no answers, the skill's rule is that Claude never re-pings on its own.